A deployment, for `ant apply` (`ant` CLI 1.30.0 or later), is a Markdown file in `deployments/`. Its frontmatter is the Claude API request body, and its prose becomes the message that starts each session. This `deployments/nightly.md` sets a cron schedule:

```markdown
---
name: Nightly review
agent: ../agents/reviewer.md
environment_id: ../environments/cloud.yaml
schedule:
  type: cron
  expression: "0 3 * * *"
  timezone: America/Los_Angeles
---

Review any open pull requests. Start with the oldest.
```